**Overheard at a whiteboard: can a message thread carry a long job?**

**Priya:** I want to launch a task that takes most of the afternoon. The Claude Messages API has message threads now, so the API can remember everything and I can come back later.

**Tomas:** Threads are in beta, and they solve a smaller problem. Normally the Messages API is stateless, so every request repeats the full history. A thread lets the API hold the conversation so that your later requests include just the new messages.

**Priya:** Then it does remember. For how long?

**Tomas:** Briefly. You plan on expiry 5 minutes after the last response the API stored. There is also a ceiling: no thread survives more than 1 hour past its last use, because the API deletes it by then.

**Priya:** So if a user takes a 20-minute break, I shouldn't count on the thread.

**Tomas:** Right, and it is best-effort to begin with. Your application has to retain the entire conversation whether or not it uses a thread.

**Priya:** What fits the afternoon job, then?

**Tomas:** Look at Claude Managed Agents. It is a configurable agent harness that is already built and runs in managed infrastructure. Long-running tasks and asynchronous work are what it is best for. The Messages API is the pick when you want to write the agent loop and control it closely.